An event from September 2026 falls after the date through which Claude Fable 5.2 and Claude Haiku 5.5 have their most extensive and reliable knowledge, which is June 2026. The same event falls before the corresponding date for Claude Opus 5.6 and Claude Sonnet 5.6, October 2026. That date is known as the reliable knowledge cutoff. Claude Fable 5.2's training data cutoff is likewise June 2026.